Every morning at six, an agent texts shift reminders to a cleaning company's staff. The company runs self-hosted Claude Managed Agents with Docker Compose, has just swapped in a backup taken on 0.20.0 or later, and has only the `postgres` service up. The developer wants no reminders going out from old timetables.

Timed jobs like this are scheduled deployments, and they follow the schedules in the backup even if they were later archived, paused, or edited. This command pauses all of them. It runs in the old Compose directory, the one for the release that the backup came from:

```bash
docker compose exec -T postgres sh -c 'psql -U "$POSTGRES_USER" -d "$POSTGRES_DB" \
    -c "UPDATE deployments SET paused = TRUE, next_run_at = NULL WHERE archived_at IS NULL AND NOT paused RETURNING id"'
```

The container sets `$POSTGRES_USER` and `$POSTGRES_DB`, so they stay as written. The developer saves the output, a list of the IDs that were paused.